An agent whose tool list differs by a single tool between two Claude API calls loses its cached content from that point on. So does an application whose serializer writes the same JSON keys in a new sequence. In both cases the requests diverge at one byte, and each `cache_control` breakpoint located at or beyond that byte no longer matches. The reason is the prompt caching cache key, which is built from the rendered prompt's exact bytes up to each breakpoint.